# Glossary: five terms behind Linked billing

Linked billing, in beta on the Claude API, lets the customers of a product pay for the Claude usage inside that product through their own Claude organization. These terms describe its parts.

**OAuth app.** The app that a developer registers for the product. Linked billing is a feature of Claude Platform OAuth, so it depends on this app. Each customer links their organization to it once, and the developer then picks the payer on every Claude API request.

**User profile.** A record that the developer creates in the developer's own organization to stand for one customer.

**Connection.** The tie between a customer's Claude organization and their user profile. It forms when someone at the customer clicks the "Link your Claude organization" button in the product and approves the app on Claude's approval page. That person needs the Admin or Billing role in the customer's organization and can set a monthly spend cap for the app. The organization owns the connection, so the approver's departure doesn't remove it.

**Operator service account.** A non-human account in the developer's Claude organization, and the only account that can bill linked customers. The developer's back end sends customers' requests as this account. A customer's own OAuth access token counts as this account too, with one limit: it can bill that customer and no other.

**`billing_policy`.** The request body field that settles who pays when the operator service account sends a request for a linked customer, whose user profile is named in the `anthropic-user-profile-id` header. Setting `bill_to` to `user_profile` charges the customer. Setting it to `self`, or leaving `billing_policy` out, charges the developer.